**SDK middleware, custom retries and server-side fallback**

SDK middleware is one of two client-side ways to retry, on another model, a request that Claude Sonnet 5.6 refused. The other is a retry that you write yourself. Server-side fallback, in beta on the platforms that support it, does the job on the server instead. The choice of model is restricted in two situations: when you name your own fallback models, and when you redeem a fallback credit on your own retry. Both permit only `claude-sonnet-5-5` and `claude-sonnet-5`.